**Separate sessions instead of subagents**

Separate sessions are the right tool in Claude Code for two kinds of work: work that needs to keep running in parallel, and work that won't fit in one context window. Claude can pass findings between the sessions. Subagents, by contrast, operate within a single session and return their results to its main conversation, where many detailed reports can consume significant context.